In the Claude API Go SDK, the pointer type `*anthropic.Error` represents every non-2xx HTTP response. There is no Go type reserved for 404, another for 429 and a third for server errors. A rejected request, a missing model and an overloaded service all come back as this same type. The Python, TypeScript, Ruby, Java, C# and PHP SDKs work differently, defining status-specific exception classes such as `NotFoundError` or `RateLimitException`. Go code instead distinguishes failures by reading the `StatusCode` field on the single error value.